A maintenance ticket at an online pharmacy-supplies distributor reads: "Upgrade the Claude link to the order system, and refresh its credentials while you're in there." Sales staff use that link all day, and the engineer wants no interruption.

The second half of the ticket would cause one. The link is an MCP tunnel in Claude Enterprise that runs release 3.0.0 or later, and its page in **Organization settings > Tunnels** shows a **Beta token**. Rotating that token disconnects the tunnel clients that use it, meaning the running `tunnel-client` instances holding it lose their connection. So on release 3.0.0 or later, the engineer leaves the Beta token alone during the upgrade and follows the normal steps for upgrading to a new release: verify it, prepare it, apply the change, and test with a tool call.